Comment events on a published Claude artifact come in several kinds, including starting a thread, replying, granting or revoking a thread's Claude activation, and sending a comment to Claude or withdrawing it. The Claude API's compliance feed (`GET /v1/compliance/activities`) distinguishes them with fifteen strings: "create_thread", "reply", "edit_comment", "delete_comment", "delete_thread", "move_thread", "resolve", "reopen", "asked_resolve", "session_resolve", "activate_thread", "deactivate_thread", "send_to_claude", "unsend_to_claude" and "unspecified". Each `claude_artifact_commented` activity carries exactly one of them in its `comment_action` field.